**Worked example: fitting a manual MCP tunnel to a team's naming scheme**

A platform team prefixes its Kubernetes Secrets with `search-`. It is deploying an MCP tunnel for Claude Platform (research preview) with Anthropic's Helm chart 2.1.0 in manual mode, where the team supplies the tunnel token from the Claude Console and a server certificate of its own. The chart permits any Secret name but reads fixed keys, so the team renames the Secrets and leaves the keys alone.

```bash
kubectl create namespace mcp-tunnel --dry-run=client -o yaml | kubectl apply -f -
kubectl -n mcp-tunnel create secret generic search-tunnel-token \
  --from-literal=tunnel-token='eyJ...'
kubectl -n mcp-tunnel create secret generic search-tunnel-cert \
  --from-file=tls.crt=data/tls.crt \
  --from-file=tls.key=data/tls.key
```

The namespace line is safe even though a colleague created `mcp-tunnel` earlier: on an existing namespace it is a no-op. Next, `values.yaml` refers to the new names in place of `mcp-tunnel-token` and `mcp-tunnel-cert`:

```yaml
setup:
  enabled: false

external:
  tunnelTokenSecretName: search-tunnel-token   # key: tunnel-token
  serverCertSecretName: search-tunnel-cert     # keys: tls.crt, tls.key

gateway:
  config:
    tunnel_domain: YOUR_TUNNEL_DOMAIN_HERE
    routes:
      search: http://search-mcp.internal:8080
```

The `tunnel_domain` placeholder must be replaced with the domain from the tunnel's Console detail page. The key cannot be dropped while `setup.enabled` is false. Only with setup enabled does the chart supply the value itself, from the Secret, through a `-tunnel-domain` flag.

`routes` maps a name to an upstream MCP server. A trial with the sample server would use `echo: http://hello-mcp:9000` instead. That address is an in-cluster Service, and if the team's managed Kubernetes distribution puts its Service CIDR outside the standard private ranges, the file also needs `gateway.config.upstream.allowed_ips`.